**Reading the provider's own error message**

On a 400 or 401 error, a Claude for M365 user or admin may need the exact message that the LLM gateway or cloud provider sent back, beyond the wording that the add-in displays. On third-party platform connections (a gateway, Bedrock, Vertex AI, or Foundry), that message is found in the text under `Raw error`. To get to it, select the copy icon beside the error, or the option named Copy error details.